**The `"default"` mode of `fallbacks`**

The `fallbacks` parameter configures server-side fallback in the Claude API, which concerns fallback models for refused requests. Its `"default"` mode, added July 24, 2026, applies Anthropic's recommended fallback models by refusal category. At that release server-side fallback was in beta, and `"default"` mode requires this beta header value:

```
server-side-fallback-2026-07-01
```